Ninety percent of Trust Wallet's crypto support tickets were automated, as were 75% of the tickets at Halo Collar, and a varied set of client deployments landed at 65-75% automation. Anthropic published these numbers in a customer case study. They all describe one vendor's platform, whose AI support agents are powered by Claude in Amazon Bedrock: the customer support automation company Kodif.